Skipped session store tests in the Claude Agent SDK for Python repository have two expected causes. Live end-to-end suites for S3, Redis and Postgres stay skipped until their `SESSION_STORE_*` environment variables are set. The unit tests skip through `importorskip` when their optional dependencies are missing. In-process mocks cover two backends (`moto` for S3, `fakeredis` for Redis), but Postgres has none and is live-only. The missing dependencies come from the `[examples]` group:

```bash
pip install -e '.[dev,examples]'
pytest tests/test_example_s3_session_store.py \
       tests/test_example_redis_session_store.py \
       tests/test_example_postgres_session_store.py -v
```